**Late results go ahead of text**

Late results, the follow-up `tool_result` blocks that async tools on the Claude Messages API use to deliver a slow call's output, follow the layout rule of every `user` message: results first, text afterwards. No order is required among the results themselves. In this message the late result for `toolu_01` precedes the `wait` answer, and swapping those two would be equally valid:

```json
{
  "role": "user",
  "content": [
    { "type": "tool_result", "tool_use_id": "toolu_01", "content": "Job 12 has finished. All tests passed." },
    { "type": "tool_result", "tool_use_id": "toolu_02", "content": "A result arrived." },
    { "type": "text", "text": "Summarize the run for me." }
  ]
}
```